In the Claude Console, **Delete encryption key** removes the record that Claude keeps for a customer-managed encryption key (CMEK). That record points to the key in your key management service (KMS), and deleting it is a different action from deleting the key in the KMS. The option works only while no workspace uses the key, and archived workspaces count. Deleting the record can't be undone.